File transfers with managed MCP (Model Context Protocol) servers changed in Claude Desktop v19.56994.1 (2026-12-22) for third-party (3P) deployments that had turned them on. Claude asks once per server before the first file it sends, and before the first file it saves. A scheduled task moves no files until a user approves. The release set the sizes at up to 499 MB for files that Claude sends and up to 500 MB for files that it saves.